**`claude_tag.slack_workspaces` (Anthropic Python SDK, beta)**

`client.beta.organization.claude_tag.slack_workspaces` covers Claude Tag's Slack workspaces with three methods. `retrieve(id, **params)` uses GET /v1/organizations/claude_tag/slack_workspaces/{id}, and `update(id, **params)` uses POST on the same path; both return `BetaClaudeTagSlackWorkspace`. `list(**params)` uses GET /v1/organizations/claude_tag/slack_workspaces and returns `SyncPageCursor[BetaClaudeTagSlackWorkspace]`. The SDK reference lists no create or delete method here, although `slack_channels` has both.

```python
client.beta.organization.claude_tag.slack_workspaces.retrieve(id, **params)
client.beta.organization.claude_tag.slack_workspaces.update(id, **params)
client.beta.organization.claude_tag.slack_workspaces.list(**params)
```